Aisha, a marketing analyst whose company is on an Enterprise plan, asks Claude in Chrome to pull figures from a competitor's website. Claude can't access the site. She has gone through her own permission choices twice and found nothing that explains it.

The cause may lie above her account. On Team and Enterprise plans, admins can set organization-level controls for Claude in Chrome. An allowlist restricts Claude to approved sites only, and a blocklist keeps Claude off specific sites regardless of user permissions. If she is unable to access a site with Claude, her organization may have restricted it in one of these ways, and her own approval would not override a blocklist.

Her next step is to contact her admin for more information. The Help Center article "Claude in Chrome admin controls" also describes these settings.